**`scripts/test` in the Anthropic Terraform provider repository**

`scripts/test` executes the schema and unit tests of the Anthropic Terraform provider in the anthropics/terraform-provider-anthropic repository:

```sh
$ scripts/test
```

By default, the script does not run acceptance tests. The contributing guide gives the reason: acceptance tests interact with real resources in the cloud, and running them could incur fees.